A script that labels each new Claude Tag Bundle credential with text copied from elsewhere should check that text first. The label can't include `sk-ant-`, can't be blank, and has to fit on a single line. When the Claude Tag API (beta, Claude Enterprise organizations only) refuses a field in an add request, it stores no credential at all. The field that carries this label is the required string `display_name`.